The Meeting SDK macOS Guide is a reference file in the partner-built Zoom plugin for Claude, which is kept in Anthropic's knowledge-work-plugins GitHub repository at `partner-built/zoom-plugin/skills/meeting-sdk/macos/macos.md`. Its stated scope is integration of the Zoom Meeting SDK (software development kit) on macOS. Within that scope it covers four areas: the default and custom user interface (UI), authentication, joining and starting meetings, and in-meeting feature controllers.